Raw data helper/delegate interfaces form one notable area of the Zoom Meeting SDK for macOS API. Three more sit beside it: interfaces related to AI companion, smart summary and avatars; the meeting, audio, video, share, webinar and breakout modules; and the ZoomSDK service/controller interfaces. This grouping comes from "Notable API Surface Areas" in the macOS Reference Map, a reference file of the partner-built Zoom plugin for Claude in anthropics/knowledge-work-plugins.